**Asking Claude Code for a careful answer instead of a fast one**

Some bugs survive two attempts at a fix, and a wrong third attempt can waste hours. For problems like that, you can trade speed for depth: Claude Code can spend more time and follow more lines of reasoning, producing a result that has a better chance of surviving close review. The way to request this maximum reasoning depth is to type `/effort max` before you explain the bug. Expect a longer wait, and reserve it for your hardest open problems.